A contract data analyst named Devon spends three days a week at a parks agency and two at a water agency, and he holds a Claude for Government account in each agency's tenant. The parks agency's IT lead keeps finding that drafts Devon wrote in their office ended up under the water agency's account, simply because that was the one he had signed in with.

This is the case that tenant restrictions in Claude for Government address: people on one network hold accounts in more than one agency's tenant, and the agency needs work done from its network to stay within its own tenant. The parks agency's proxy injects an `Anthropic-Allowed-Tenant-Ids` header listing only its own tenant ID. Through that proxy, Devon's parks account keeps working and his water agency account is refused. Traffic that bypasses the proxy is not restricted.